`anthropic_beta_bedrock_agent` in the Anthropic Terraform provider leaves an omitted custom-tool `permission_policy` to the service, which fills it in. This carries a warning: if such a tool is edited or moved, a policy that was set outside Terraform is lost. The plan doesn't name the loss and only says "(known after apply)".